Retrying a refused request remains possible in Ruby even where the provider has no server-side refusal fallback, because the Anthropic Ruby SDK can do it for you. Drop `fallbacks` from the request, create a fresh state object for each conversation, and send it as `request_options: {fallback_state: ...}` on each `client.beta.messages` call. The retry itself comes from `Anthropic::BetaRefusalFallbackMiddleware`, configured with a model ID from that provider.

```ruby
fallback = Anthropic::BetaRefusalFallbackMiddleware.new([{model: provider_fallback_model_id}])
client = Anthropic::Client.new(middleware: [fallback])

conversation_state = Anthropic::BetaFallbackState.new
client.beta.messages.create(
  model: provider_model_id,
  max_tokens: 16000,
  messages: [{ role: "user", content: "List the main topics" }],
  request_options: {fallback_state: conversation_state}
)
```